**Revoking every connection of your app on one customer's profile**

A Linked billing customer in Claude Platform OAuth (beta) can make a connection to your app after you saved their IDs. A revocation that targets the whole profile covers that later connection too. To get that reach, post to `https://auth.claude.com/v1/oauth/revoke` with `user_profile_id` where `connection_id` would otherwise go, as shown below. When you hold the ID of the connection, prefer the narrower request, which sends `connection_id` and ends only that connection.

```json
{
  "user_profile_id": "uprof_01HV9Z",
  "client_id": "clid_01ABcDeFgHiJkLmNoPqRsTuV",
  "client_assertion_type": "urn:ietf:params:oauth:client-assertion-type:jwt-bearer",
  "client_assertion": "YOUR_CLIENT_ASSERTION_JWT"
}
```